# MCP soft freeze

Soft freeze is the milestone of the Model Context Protocol (MCP) release cycle that falls 2.5 months before a specification release. It closes review and fixes the scope of the release. Every SEP (a proposal to change the specification) included in that release must be Final and merged by this date. Final is the status a SEP reaches once its sponsor has verified all required artifacts. Release managers publish the frozen scope and the list of deferred proposals.